**Does the Claude Managed Agents API offer anything like an ETag or compare-and-swap for agent updates?**

Yes, through the optional `version` field on `POST /v1/agents/{id}`. Supplying it, as an integer of 1 or more, turns on optimistic concurrency: the update is checked against the agent's current version.

```json
{"version": 4, "description": "Reviews pull requests"}
```

If the agent is no longer at version 4, the request returns a 409. Re-read the agent with `GET /v1/agents/{id}`, take the fresh `.version`, and retry. Supplying `version` is the recommended default and suits interactive callers, where another person may have edited the agent since it was loaded. Omitting it applies the update unconditionally.